**I'm about to write my very first Claude skill and I'm not sure I'll structure it well. Is there anything that walks you through it?**

Yes, the skill-creator skill does that. A skill is a set of custom instructions, written in a `SKILL.md` file, that extends Claude's capabilities for a specific task or domain, and skill-creator is a skill whose job is guiding you through making well-structured ones. It asks you clarifying questions, suggests improvements to your skill's description, and helps format the instructions properly. You can get it from the Skills repository on GitHub or use it directly via Claude.ai. Anthropic's November 19, 2025 guide "How to create Skills" calls it particularly valuable for your first few skills.